Dana administers Claude Code for an organization that has the Claude Code + Cowork HIPAA configuration. After an update, developers told her that new sessions in the terminal and in VS Code were opening in a different permission mode than before.

The mode they saw was auto mode, in which a safety check decides whether actions go ahead. Claude Code 2.1.326 (November 16, 2026) made auto mode the starting default for terminal and VS Code sessions in organizations with that configuration. If Dana doesn't want it, the `disableAutoMode` setting turns it off.

The same release changed who does the checking for these organizations. On a direct Anthropic API connection, the server-side classifier began checking auto mode actions, just as it does for other organizations. Developers can run `claude --version` to see which version they have installed.